**Is there measured evidence that a "please consult the advisor" message does anything, or is it folklore? My executor is Claude Haiku 4.5.**

Anthropic measured it, and your executor is the case it was designed for. The advisor tool (beta in the Messages API, header `advisor-tool-2026-03-01`) lets a faster executor model consult a higher-intelligence advisor model while it works. The mid-conversation nudge is a short user message sent when a Haiku executor has finished its first assistant turn without calling the advisor. In Anthropic's testing, it raised task pass rates on Claude Haiku 4.5 by roughly 7 percentage points. That gain is tied to the model family: Sonnet executors showed no measurable change, and Opus executors did slightly worse and should not be nudged.